**Listing, retrieving, editing and removing published documents from Claude**

Once a shareable document has been published from Claude, its author may want to change the title, revise the body text, read the content again or remove it when it is no longer needed. One Claude marketplace plugin covers each of those cases and can also list the user's documents. Content is fetched by slug, meaning the identifier that picks out a particular document. These management functions sit alongside publishing in the grtwo-docs plugin.